One pass over everything in `messages`, producing one summary, is what the Claude API performs when an application wants its conversation condensed. The application submits the history just as it is at that moment and signals its intent with a small object whose `type` is `"summarize"`. That object belongs in the `compaction` parameter, written in the Python SDK as `compaction={"type": "summarize"}`. The feature is on-demand compaction, a beta that requires the `compact-2026-09-04` header.